**Reading a failed shell command's status in a Claude Code hook**

When a `PostToolUseFailure` hook handles a Bash or PowerShell failure, stdout and stderr are not delivered separately. They come mixed together in a single block inside the `error` string. A handler also has to cope with a bare failure message, which can occur when Claude Code was unable to launch the shell process. For a command that did run and exit, the status sits above the output on a first line reading `Exit code N`.